The message threads beta arrived on the Messages API on November 2, 2026, and a request enabled it with this beta header value:

```
message-threads-2026-08-12
```

Threads targeted long conversations and agent loops, which gained smaller requests and a lower time to first token because the API held the conversation on the server. Four platforms offered the beta: the Claude API, Claude Platform on AWS, Claude Models on Google Cloud (Anthropic managed), and Claude in Microsoft Foundry.